**Q: Does SlickTrip have its own tools for hotels, or is everything in the Claude plugin about flights?**

Hotels have a dedicated set. The SlickTrip plugin in the Claude marketplace lists six hotel tools: `search_hotels`, `track_hotel`, `hotel_details`, `hotel_price_calendar`, `hotel_booking_options` and `add_hotel_bucket_list`. On the hotel side, SlickTrip searches with live prices and can place an alert on a hotel stay, emailing or texting you when the price drops. A bucket list is its term for an alert with flexible dates and a price you are willing to pay. When you want to book, SlickTrip lists the sellers currently offering the stay and takes no payment itself.